# Who Handles What: Routing Enterprise Frontier Safeguards Setup Requests

Some setup tasks for Enterprise Frontier Safeguards (EFS, in beta) are self-service in the Verification Portal, Anthropic's site for applying to programs. Others go to Anthropic. This table sorts requests that come up after approval.

| Request | Platform | Who acts |
| --- | --- | --- |
| Mark an organization as internal use or customer use | Claude Platform | You, in the portal's setup prompts |
| Reverse **Customer use** | Claude Platform | Not you: the company can't undo this selection itself |
| Set internal use or customer use | Claude Platform on AWS, Claude Models on Google Cloud (Anthropic managed) | Your account team or support, because the portal never asks |
| Link a needed organization that the prompts leave out with no explanation | Claude Platform | Anthropic support |
| Check the data retention exemption | All three | You |

**The exemption on AWS and Google Cloud.** The data retention exemption lets an organization that already has Legacy zero data retention (Legacy ZDR) use supported Covered Models, the models that require data retention, under Legacy ZDR. On Claude Platform on AWS and Claude Models on Google Cloud (Anthropic managed), an eligible organization receives it once it is set to internal use. The request to the account team or support is therefore the step that leads to it. An organization with HIPAA readiness turned on isn't covered.

**Checking it yourself.** From a Legacy ZDR workspace in an internal use organization, send one request to a supported Covered Model. A successful response shows that the exemption is in place. A data retention error has two possible causes: the organization lacks the exemption, or the model is one that the exemption doesn't support. Confirm the model before you report a missing exemption.